# Decision guide: changing how far Claude Approvals organization rules reach

A Claude Approvals organization policy is the `.claude/approvals.yml` in your config repository, and it acts as the parent of every repository's root policy file. The right change depends on whether you want to adjust one rule or end all of them.

**You want to change which side wins on certain files.** Set `nested` on the organization's rule to `overwrite`, `inherit` or `bypass`. It works the way it does in any parent policy file.

**You want the organization's rule alone to decide.** Choose `nested: bypass`. Where the rule has a `verdict` and applies to a file, the repository's rules for that file are skipped, and so are the organization's `overwrite` rules. Stricter repository rules and those marked `inherit` are skipped as well, so `bypass` can loosen review.

**You want the organization policy off.** Someone with an Owner role or the Claude Ship Admin permission opens **Organization settings > Claude Ship** at claude.ai/admin-settings/claude-ship, clicks **Edit** on the GitHub organization's row, and turns off **Organization policy**. Picking another **Config repository** there is an Owner's job. With the switch off, a check required on the default branch normally ends neutral in a repository without a policy file, which GitHub counts as a pass.

**You plan to delete the policy file or remove the Claude GitHub App from the config repository.** Either action also stops the organization's rules.

Turning the switch off, deleting the file and removing the App share the same cleanup. Beforehand, remove `"@name"` and `org/<name>` references from repositories' policy files. In repositories that will have no rules, check how GitHub treats stale approvals and stop requiring the **Claude Approvals** check. Afterward, dismiss Claude's approving reviews on their open pull requests.